**I've budgeted a couple of days to write a little gallery for our Claude eval: screenshots from the computer-use runs, charts, the odd PDF. Before I start, does the claude-api skill already cover this?**

If you have the skill's full eval viewer (`build-report.mjs`), skip the gallery. It ships prebuilt rendering for input PDFs and images, computer-use screenshots, generated HTML, SVG and plots, and files the model wrote. Your runner's whole job is to fill the attachment slot: inputs go in `attachments` on the `results.jsonl` row, and outputs go in `attachments` on the trace turn that produced them.

Confirm the builder exists first, because the full viewer isn't extracted with the skill and is usually absent. The always-present lite builder (`build-report-lite.mjs`) renders none of these artifacts; it links the trace file and you open the `ref` paths directly.